**One route, one reasoning configuration**

An application with a quick-answer endpoint and a deep-analysis endpoint should give each endpoint its own fixed reasoning configuration for the Claude API. If the configuration instead varies between requests in a cached conversation, the cached messages are always lost. On models that place the thinking configuration before tools and system in the rendered prompt, the cached tool definitions and system prompt go as well. The settings to hold steady are the top-level `thinking` and `effort`.